**Timeline: how a cease-and-desist draft is finished in the ip-legal plugin**

The ip-legal plugin in Anthropic's claude-for-legal GitHub repository includes a cease-desist skill. Its send mode, started with `/ip-legal:cease-desist --send`, drafts a letter demanding that an infringer stop. The skill sets out this order for the last stage of the work, after the user has engaged with the pre-delivery gate.

1. **Preview in chat.** Claude is told to display the draft as plain text and iterate with the user before anything is committed to disk. The preview ends with a closing note for the reviewer: this is a draft for attorney review, not a letter ready to send, and a licensed attorney reviews, edits and takes professional responsibility before sending.

2. **Write the file.** The `docx` skill produces the letter at `<matter-folder>/cease-desist/<slug>/draft-v<N>.docx`, or at `cease-desist/<slug>/draft-v<N>.docx` when working at practice level. Two things are removed from it: the reviewer's closing note and the work-product header.

3. **After approval, write the checklist.** Claude saves a post-send checklist to `<matter-folder>/cease-desist/<slug>/checklist.md`. Its items are the approver's final read, all `[VERIFY]` markers resolved, all `[CITE]` placeholders filled and verified, privilege markings stripped from the outgoing letter, approver signed, delivery method executed, proof of delivery retained, compliance deadline calendared, an escalation plan if there is no response, and the matter created in `matters/` if it does not already exist.

4. **Before sending, verify the law.** Every `[CITE:___]` placeholder, and every cite carried over from a template or provided authority, counts as unverified until it has been run through a citator, a tool for checking whether an authority is still good law. Each one must be confirmed on a legal research platform, because fabricated or misquoted cites in a sent assertion letter are professional responsibility exposure.